Scrolling through Claude's Connectors directory on her work computer, marketing analyst Dana opens entry after entry. She wants to know which services will put something clickable in the chat, like a dashboard she can filter, and checking each one by hand is slow.

What she is looking for are interactive connectors: connectors for which Claude displays an app from the service right in the conversation, where she can click, filter, or edit. The Connectors directory groups them under the name **In-chat UI**. In claude.ai and the Claude desktop app, Dana opens the directory's In-chat UI list at https://claude.ai/directory/in-chat-ui, which shows only interactive connectors. Claude for iOS and Android takes a different route: there, **In-chat UI** is a choice in the directory's sort and filter menu.